A thank-you note from a family about a funeral service appears as a sample `<request>` in Anthropic's ticket routing prompt, and the answer Claude should give comes right after it:

```text
<summary>User leaves a positive review of their experience.</summary>
<intent>Support, Feedback, Complaint</intent>
```

Every sample in the prompt is paired with its expected output in this manner. The pairs show Claude the output format and make classification more accurate and more consistent. This technique is known as few-shot prompting.